**Glossary: terms behind Claude API rejections in limited sandboxes**

The entries below belong to Claude Managed Agents, a beta feature (header `managed-agents-2026-04-01`).

**Limited sandbox.** A cloud sandbox with `limited` networking. The Claude API rejects certain calls made by code inside it.

**Restricted call.** A Claude API call that the restrictions cover. Two factors decide whether it fails: the action it performs and the Claude organization that owns its API key. One group of calls fails no matter which organization's key is used. A second group fails only when the key's owner is another organization.

**Session's organization.** The Claude organization that runs the session, with all of its workspaces.

**Another organization.** Any Claude organization besides the session's. Common ownership makes no difference, so a company's second organization qualifies.

**Trusted organization.** An organization you trust, whose access tokens and API keys are left out of the "another organization" category. One exception applies: when a call triggers a Claude Code routine, a trusted organization's credentials do count as another organization's.

**Affected credentials.** API keys are one kind. Claude API access tokens and other Claude credentials can fail on the restricted calls as well.

**Rejection error.** A restricted call comes back with status 400, 403, or 404. As one case, a Messages API call from a limited sandbox with another organization's key receives a 403 whose message is `Access restricted by network policy. Contact IT Administrator.` Before December 14, 2026, the API still accepts many restricted calls, that one included.

**Moving a call.** The remedy for a restricted call: running it outside the sandbox.